**Q: `healthcare` doesn't mention Claude or Anthropic, so surely I can use it as my Claude Code marketplace name?**

You can't, because Claude Code reserves `healthcare` as a community marketplace name, along with `claude-community` and `claude-plugins-community`. Two plugin directory names are reserved as well: `anthropic-plugin-directory` and `claude-plugin-directory`. All five follow the same rule as the official marketplace names. They are available only to a marketplace whose marketplace source (the object that says where Claude Code fetches the marketplace file) is a `github` or `git` source under `github.com/anthropics/`. For a marketplace hosted elsewhere, choose another value for `name` in `marketplace.json`.